Developers who want AI assistance while creating Wix sites and apps, and while managing and deploying those projects, have a dedicated option in the Claude marketplace. The listing addresses them directly with the line "For developers: build and deploy Wix apps." The tool being described is the Wix plugin for Claude, the same plugin that lets users request a website and buy a domain from the chat.